Months after launching a trivia-writing agent for a pub quiz app, its developer assumes that old sessions cleaned themselves up when each conversation ended. He never wrote any deletion step.

With Claude Managed Agents (beta), that assumption is wrong. Sessions are stateful resources, and their transcripts persist until you delete them. The old trivia transcripts stay until he removes them, so clearing them out is a task for him to schedule.

The formal status matches this behavior. Managed Agents is not eligible for zero data retention (ZDR), and that covers the endpoints `/v1/agents`, `/v1/sessions` and `/v1/environments`. One exception exists: self-hosted Managed Agents under Legacy ZDR. Unless the quiz app's setup is self-hosted and under Legacy ZDR, the exception does not apply to it.